Keeping configuration and credentials apart is the goal when hosting the Claude apps gateway on Kubernetes. Ordinary settings go in a ConfigMap, secret values go in a Secret, and both are mounted for the gateway. The gateway's YAML then points at each secret through an environment variable or through the `${file:/path/to/secret}` syntax. Workload identity from the platform is a better choice than static keys. Because the gateway is stateless, the whole arrangement runs as a standard Deployment.